**The `"tool_use"` branch of the support chatbot**

`"tool_use"` is the content block type that starts the tool round trip in Anthropic's Python customer support chatbot. Only the last block of Claude's response is tested. On a match, the app runs the named tool with the given input and stores Claude's full content as an assistant message. It then appends the tool's result and calls the Claude API again for the reply that the customer sees. `handle_tool_use` is the app's method for running the tool.

```python
if response_message.content[-1].type == "tool_use":
    tool_use = response_message.content[-1]
    result = self.handle_tool_use(tool_use.name, tool_use.input)
    self.session_state.messages.append(
        {"role": "assistant", "content": response_message.content}
    )
```